`private_key`, the unencrypted RSA private key in PEM format for an `oauth2_jwt_bearer` credential, can be up to 65,536 bytes in the Claude Tag API. The same limit applies to `key`, the secret of a `gcp_service_account_key` credential. Both fields go in the `auth` object of a Claude Tag Bundle credential. A request with a larger value returns `400` with no error code. The Claude Tag API is in beta and is available to Claude Enterprise organizations only.